# Troubleshooting: common misreadings of the MCP Inspector V2 roadmap

These entries address confusion about the plans of the Inspector V2 Working Group, which is building the next Model Context Protocol (MCP) Inspector in `modelcontextprotocol/inspector`. They reflect the group's initial charter, which Co-Lead Cliff Hall authored and which was adopted on 2026-04-11 for SEP-2149 compliance.

**Misreading: general availability of Inspector V2 comes with TypeScript SDK V2.**
The charter schedules these separately. Publication and general availability of the new Inspector family, meaning the Web, CLI and TUI (terminal UI) Inspectors, is targeted for the end of Q2. Moving Inspector Core, the shared code behind all three, onto MCP TypeScript SDK V2 is a different criterion set for the end of Q3.

**Misreading: the Q3 date for SDK V2 is within the Inspector group's control.**
That milestone is gated by when the TypeScript SDK Working Group delivers. SDK maintenance is out of scope for the Inspector V2 group, whose part is adopting SDK V2 inside Inspector Core once it is available.

**Misreading: the existing Inspector stays on `main`.**
The plan calls for the current Inspector to leave `main` for the `v1.x` maintenance branch and to be officially deprecated by the end of Q2, the same deadline set for general availability of its replacements.

For the current status of any of these items, ask in `#inspector-v2-wg` on the MCP Discord or in GitHub Discussions in `modelcontextprotocol/inspector`.